A forum moderator for a developer tool notices that users raise the same complaints month after month, while the people who plan features never seem to hear them. She needs an argument that will persuade her managers to care.

Justin Dorfman, Open Source Community Manager at the code intelligence company Sourcegraph, described that gap in Anthropic's Claude Enterprise case study. He said, "there was a disconnect between the community and our product team. To reduce churn and increase retention, we need to listen to our customers." Churn means customers leaving, and retention means keeping them. Dorfman added a second reason: those customers are "crucial for gauging developers' use of AI, which informs our enterprise offerings." Sourcegraph's response was to use Claude to analyze community feedback and produce weekly reports for its product team.